One voice runs through everything a learner receives after a misconception has been diagnosed in Claude. The explanation, lesson, workbook and concept map read consistently, and all four are pitched at the learner's real comprehension level. The work also carries on from the first diagnostic question to the last artifact. This persistence across diagnosis, explanation and artifact creation is a behavior of Claude Opus 5.5.